**I'd like to tag each Claude Managed Agents session with my own labels, such as team, ticket number and feature name. I have about a dozen in mind. Is there a spot for that?**

The session's `metadata` field is the place, but a dozen is too many. It is an object of user-provided key-value pairs with a maximum of 8 keys, so pick the eight labels you need most and keep the remainder in your own system, stored against the session's `id`.

Your labels come back as part of the session object that the API returns. They also aren't frozen at creation: `metadata` is among the fields a session update can override, along with `title` and the session-local `agent.tools` and `agent.mcp_servers`.